**Our Claude Enterprise cost query works until I filter by workspace. Then I get nothing, with no error. What's wrong?**

On Claude Enterprise, a filter on `workspace_id` matches nothing in the beta Usage and Cost Analytics API, and the same goes for `api_key_id` and `service_tier`. The request succeeds and simply returns no rows, so remove those filters.

Switching endpoints won't change it: every filter works on both `/v1/organizations/analytics/usage` and `/v1/organizations/analytics/cost`, and this behavior isn't specific to one of them.

Silent misses also happen outside Enterprise. An ID that doesn't exist, or a typo in a `models[]` value, matches nothing instead of returning an error. When a filtered query is unexpectedly empty, rerun it without the filter and check the spelling of each value.